For a hackathon tool, a student wants two named team spaces to exist inside the meeting. His C++ app has just been told that it may create them, and he needs to know what to call and in what form to pass the names.

In the Zoom plugin's workflow example for the Zoom Windows Meeting SDK (anthropics/knowledge-work-plugins), this happens in the handler for the Creator role, the role that creates and modifies breakout rooms through the `IBOCreator` interface:

```cpp
void OnCreatorRoleReceived(IBOCreator* creator, IBOData* data) {
    // Step 1: Configure options
    ConfigureBreakoutRooms(creator);
    
    // Step 2: Create rooms
    creator->CreateBO(L"Team Alpha");
    creator->CreateBO(L"Team Beta");
    
    // Step 3: Wait for onCreateBOResponse callback...
}
```

Options are set first with `ConfigureBreakoutRooms(creator)`. Each room then gets its own `creator->CreateBO()` call, and the name is passed as a wide string, marked by the `L` prefix, as in `L"Team Alpha"`.